A QA engineer named Chidi tests his team's MCP server by asking for an instruction package with a misspelled address. The server replies with a successful but empty result, and the test host reports nothing wrong.

That reply breaks the rules of the MCP Skills Extension (SEP-2640, created 2026-04-23), which serves Agent Skills over MCP. The `skills/get` method returns the entry for one skill, looked up by the URI of its `SKILL.md`. When that URI does not identify a skill the server serves, the server MUST return error `-32602` (Invalid params).

Chidi's bug report can give a concrete test: a call to `skills/get` with `skill://pdf-procesing/SKILL.md`, which the server does not serve, has to fail with `-32602`. The code is the same one that the standard `resources/read` method uses for unknown resources, so an unknown skill and an unknown resource are reported alike.